A high school teacher, Ms. Okafor, asks Claude to write feedback on student essays. She gave it a sample essay and her own comments on it. The new feedback copies her layout, with three short paragraphs, but misses what she actually values: quoting the student's words and suggesting one concrete fix.

Her prompt contains a bare input/output example. An example in a Claude prompt should go further and explain why the output is considered ideal. That added context helps Claude understand the reasoning behind good responses, not just their format.

After the sample feedback, she adds her explanation:

```
<ideal_output>
[Her sample feedback here]
</ideal_output>

This feedback is ideal because it quotes the student's own
sentences and gives one concrete change to make next.
```

Claude now has both the demonstration and her stated reasons for choosing it.